# Support desk script: reports about Sign in with Claude

Use this script when someone reports odd behavior in our Sign in with Claude (beta) login. It assumes an OAuth app on the standard review process in the Claude Console.

**Know the baseline.** In a healthy test, a test user signs in, Claude's approval page displays the app's name, and the token response holds an `id_token`. Test users are the people listed under **Test users** on the app's **Settings** tab.

**Report: "The page shows a web address, not your name and logo."** Ask engineering whether someone edited the live app. A new name, logo or homepage, or a new redirect URI that the domain rules don't exempt, saves immediately and sends the app back to review. During that review, people can usually still sign in, and the homepage's hostname stands in for the name and logo.

**Report: "It worked after your edit, but now I'm blocked."** Check the edit's date and result. Sign-in narrows to test users when Anthropic declines a change or hasn't approved it after 14 days. Another edit won't start a new 14 days.

**Report: "Our testers get in, but I can't." (before launch)** Look at the app's status:

- **In review:** The app was submitted and wasn't approved at once. Test users can still sign in.
- **Not approved:** Only test users can sign in. Another review has to be requested from Anthropic support.
- **Active** after review: Any Claude user can sign in.

**Report from a manager: "Where is the review result?"** Ask the person who published the app, because Anthropic usually emails the result to them.